`default_inference_geo` is the Claude Platform workspace setting that supplies the fallback geography for model inference when a Messages API request leaves out the `inference_geo` parameter. Its value must be one of the geos in the workspace's `allowed_inference_geos` list. The default is not binding on individual calls: a request can override it by naming any other allowed geo in `inference_geo`.